After building an offer package in Claude Cowork, you may want later runs to follow your own standards. A few minutes of conversation covers rules like email tone and branded deck layout. Next, send a prompt such as "Make what we've done in this task so far into a skill called /offer-package." Look over what Claude produces and save it yourself if it isn't saved yet. The result is a skill of your own.